**Q: If I practice a skill with the Coursera connector, do I get any feedback, and do I have to leave Claude to see it?**

The Coursera connector's listing in the Claude marketplace says that you receive structured feedback and that you do not need to leave the Claude chat. Its wording is: "Bridge theory to practice in a safe environment and receive structured feedback to accelerate skill mastery, all without leaving the chat." The practice in question consists of real-world scenarios, such as professional role plays, that the connector generates dynamically and grounds in verified learning material. The safe environment and the faster skill mastery are the listing's own claims about what the connector offers.